Reading through a finished proof attempt, a research software engineer sees the main target listed several times with different statuses and is unsure which entry holds. She also notices that a clumsily phrased target was never rewritten.

Both observations follow from one rule in the math-proof plugin's siege skill (`/math-proof:siege`). In its claims ledger, the headline goal is tagged `[GOAL]`, and only the newest `[GOAL]` line in force counts as the goal.

The judge sub-agent is therefore told to write a further `[GOAL]` line for the same claim in only two cases. One is a status change: OPEN to PROVED or REFUTED, or back to OPEN when a verify query finds a gap in the proof, in which case the judge also retracts the PROVED line. The other is coming back to a goal proved earlier. A new line is never written merely to re-word the claim.